**We sent questions and the customer went silent, so the inquiry is marked `stale`. That's effectively a decline for quote-build, isn't it?**

No, and the quote-build skill in Claude for Manufacturing names this as the error to avoid. The intake form's `inquiry_state` is a separate axis from the bid decision. `stale` does not block and never means declined; it means only that the customer went quiet on open questions. The skill leaves two options for a stale inquiry: quote with exclusions that name those questions, or do not quote. Either way, Claude is told never to treat the silence as a no. The state that does block is `superseded`, which means a later revision exists, and that later revision is the one to quote.